**How to read the category tags in "Powered by Claude"**

"Powered by Claude" is Anthropic's curated list of businesses that use Claude. Each entry has a short description and one or more category tags. These steps help in interpreting them.

**Step 1: check every tag on an entry.** A business can hold more than one. Highlight AI, a context-aware desktop assistant that automatically detects meetings and tasks, transcribes calls and helps with writing and research, is tagged both Communications and Data and analytics. Otter.ai overlaps with it on transcription, turning speech into text and producing meeting notes and summaries, but has the Communications tag alone.

**Step 2: expect variety within one tag.** Business intelligence includes SuperNinja, NinjaTech AI's agent for work, which uses its own virtual computer to complete workflows from deep research to coding. The same tag also appears on Mintlify, an AI-native platform for creating, maintaining and scaling documentation sites built for people and LLMs. Mintlify's other tag, Creative content, is shared with the video company Mirage.

**Step 3: separate the company from the product.** NinjaTech AI is the company and SuperNinja is its agent. Mirage is a company with two products: Captions, for generating and editing short-form videos, and Mirage Studio, for scaling video production.

**Step 4: read what the description says about models.** Appearing in the directory means a business uses Claude, but a description may mention other models. Mirage's listing says Captions and Mirage Studio are powered by Mirage's foundation models.